**Does the browser tool's overhead include my other tools?**

*My Claude agent will browse, run shell commands, edit files, and call two tools I wrote. Can I assume the browser toolset's token figure covers the lot?*

It doesn't cover them. The roughly 6,600 input tokens for `browser_toolset_20260801` with default members account for the browser use tool's own member definitions and the tool use system prompt. Any tool you use alongside it has token costs of its own. That holds for the bash tool, the text editor tool, the computer use tool, and your custom tools, and the costs are documented on the respective tools' pages. For the combined picture, estimate the request with the token counting endpoint, then read the exact count from the response `usage`.